**The nudge is not always harmful to frequent callers**

The turn-2 advisor nudge, a user message reminding an executor model to consult its advisor model (Claude's advisor tool, beta), does not automatically damage workloads that already call often. Anthropic ran it on a browse workload whose baseline call rate was 86 percent. Advisor use increased, and task performance did not drop. This result describes that one workload; the same tests associated the nudge with lower performance where first calls normally arrived at turn 7 or later.